Claude Code Action (`anthropics/claude-code-action@v1`), the GitHub action that runs Claude Code on pull requests and issues, picks its mode automatically from the workflow configuration. The deciding factor is the `prompt` input. When `prompt` is present, the action runs in automation mode, also called agent mode, and executes immediately with no @claude mention required. When `prompt` is absent, it runs in interactive mode and responds to @claude mentions.

```yaml
- uses: anthropics/claude-code-action@v1
  with:
    prompt: "Review this PR for performance issues"
    anthropic_api_key: ${{ secrets.ANTHROPIC_API_KEY }}
```

Because this step supplies `prompt`, it runs in automation mode.